**Question:** For `sshHostAllowlist` in Claude Desktop on 3P, leaving it out and setting an empty array are the same thing, right?

**Answer:** They differ. The key decides which hosts users of Claude Desktop on third-party (3P), version 1.40609.0 or later, can reach with SSH remote sessions:

- Unset: off, unless a Claude Code managed-settings `sshHostAllowlist` on the device allows hosts.
- `[]`: off. When an administrator delivers it, it also overrides a Claude Code managed-settings allowlist on the device.
- `["*"]`: users can connect to any host.
- `["build01.corp.example.com", "*.dev.example.com"]`: users can connect only to hosts that match an entry.

A value that is not an array of strings counts as `[]`. To keep the feature off regardless of Claude Code's managed settings, deliver `[]`.